After a rebranding, Henrike has to push fresh files to 200 Plugins that her retail company owns. A colleague runs a cleanup job that deletes obsolete items through the same API, and she wonders whether both jobs can go at full speed that afternoon.

They draw on one allowance. Create Plugin Version (`POST /v1/organizations/plugins/{plugin_id}/versions`), the Claude Plugins API endpoint that uploads a new version, is limited to 60 requests per minute per organization. That limit is shared by all Plugins API requests that create, change or delete something, so her uploads and his deletions count together.

Henrike's 200 uploads alone need more than three minutes' worth of allowance. She spaces them out and agrees on timing with her colleague so that their combined writes stay within 60 per minute. The Plugins API serves Claude Enterprise organizations only.